"Show me sales by region," Tomás types, and a column of numbers comes back. He manages sales for a furniture brand, and every follow-up costs him another prompt: one for a closer look at the north, one for units instead of revenue, one for the details behind a weak quarter.

His company's Model Context Protocol (MCP) server could answer with an MCP App, an interactive HTML interface that renders inside the conversation. For exploring complex data like this, an MCP App can render an interactive map. Tomás clicks a region to drill down, hovers for details and toggles between metrics, all without additional prompts. A text response might only list the figures.

The server's developer builds it by declaring a `ui://` resource in the sales tool's `_meta.ui.resourceUri` field. The chat client must also support MCP Apps, since host support varies by client.